Zero graduates: that is what a cruise line's crew development page shows, though several pursers have finished their Claude course. The JavaScript compares `enrollment.status === "completed"`, which is never true.

In the Admin API's Claude Academy enrollments, `status` is an object, and the value to test is its `type`, as in `{"type": "in_progress"}`. The completion time lives in the same object, but only a `completed` status has the `completed_at` field, and it is `null` when the date isn't known:

```javascript
if (enrollment.status.type === "completed") {
  const date = enrollment.status.completed_at ?? "date unknown";
  showGraduate(enrollment, date);
}
```

A `null` there doesn't mean that the course is unfinished, so the page should still list that purser. The `completed` status is final, so a crew member shown as a graduate of a course won't move to another status in that enrollment.